**Questions and answers: graders in a Claude prompt eval**

*What is a grader?*
In a prompt evaluation (eval) workflow, a grader is the stage that scores Claude's responses. It is the fourth of five steps, coming after the prompt has been drafted, the dataset of sample inputs created, and Claude's responses collected. Its purpose is to measure response quality objectively.

*What does the grader receive?*
It receives question-answer pairs: a question from the dataset together with the response Claude gave when that question was merged into the prompt. Every pair is fed in and scored.

*What range do scores use?*
Scores typically run from 1 to 10.

*How should a score be read?*
A 10 marks a perfect answer that leaves nothing to improve. A 4 marks an answer that is adequate but definitely has room for improvement. Lower scores indicate poor responses.

*How do per-response scores become a score for the prompt?*
Once all responses are graded, the scores are averaged. If three responses earn 10, 4 and 9, the prompt's score is 7.66, and that average is the objective measurement of the prompt's performance.

```python
scores = [10, 4, 9]
average = sum(scores) / len(scores)
```

*Is a grader easy to build?*
Building an effective one involves complexity, even though its place in the workflow is simple to describe. The surrounding five steps (draft a prompt, create a dataset, feed through Claude, feed through a grader, change the prompt and repeat) still give a solid base on which to build your own evaluation system.